A volunteer maintains a grant-letter drafting tool for a community theater, and there is no money approved for experiments. She assumes that investigating its slow Claude API calls has to wait for the treasurer.

Much of the work is unbilled. Reading the code that calls the Claude API, going through timing logs that already exist, and working out where the time goes involve no API spending. The billed part is timing a change, because that sends real requests.

If she tells `/claude-api latency-optimize` to go on without her and names no budget, it finishes everything unbilled and leaves the paid measurement as one step ready to approve. Nothing billed runs without a yes. She can bring the treasurer the findings and that single step, keeping in mind that no seconds are promised before something is timed.